Pricing information for Claude on Amazon Bedrock comes from two publishers, AWS and Anthropic. AWS supplies the Amazon Bedrock pricing page and the Bedrock pricing guide. A developer who uses Bedrock's `InvokeModel` or `Converse` API and wants Anthropic's pricing details as well will find them in the Claude Platform documentation, under the title "Cloud platform pricing".